Kwame, a freelance Android developer, has Zoom meetings running inside a client's Kotlin app and now has to add small discussion groups. He cannot tell which object to start from. According to the Zoom plugin's breakout rooms reference in anthropics/knowledge-work-plugins, the path in the Zoom Android Meeting SDK runs from the SDK instance to its meeting service and then to `inMeetingBreakoutRoomController`, the controller for breakout rooms. That controller hands out two helpers with different jobs. `getCreatorHelper()` returns the one for creating rooms, and `getAdminHelper()` returns the one for managing them. The example uses Kotlin's `?.` safe call at each step after the meeting service.

```kotlin
import us.zoom.sdk.ZoomSDK

val zoomSDK = ZoomSDK.getInstance()
val meetingService = zoomSDK.meetingService
val boController = meetingService?.inMeetingBreakoutRoomController

val creator = boController?.getCreatorHelper()
val admin = boController?.getAdminHelper()
```